**Max number of testers on an unpublished Sign in with Claude app?**

Ten. A new OAuth app for Sign in with Claude (currently in beta) starts in testing, a state where only the people on its **Test users** list can sign in, and that list holds up to 10 people. The person who created the app is already a test user.

To add someone, go to **Test users** on the app's **Settings** tab in the Claude Console, enter the email address of their Claude account, click **Add**, and then click **Save changes**. Colleagues need to be added this way too. To let any Claude user sign in, publish the app for review; an **Active** status after approval opens it to them.